Some tools that a person wants Claude to reach are cloud services, and others live on the person's own computer. Claude's connectors come in two types that match this split. A link to a cloud service such as Slack, Notion, Gmail, Google Drive, Asana, Linear or Stripe is called a web connector. A connector that runs locally on the machine, by way of the Claude Desktop app, is called a desktop extension.